A skills-tracking app at a publishing house mirrors employees' Claude courses. Its developer notices two oddities: an old course suddenly appears for one editor, and all of another editor's courses vanish.

Both fit the rules for Claude Academy enrollments listed by the Admin API at `GET /v1/organizations/academy/enrollments`. An enrollment that a member moves from a personal account to the organization counts toward the organization, so it joins the list. Its `updated_at` takes the move into account, while `created_at` remains the time when the member first enrolled.

An enrollment is deleted when the member deletes their Claude Academy data or their Claude account, which can explain the vanished courses. The list also covers current members only. The app should expect additions with old enrollment dates, and it can spot removals by comparing its stored `id` values with a full listing.